**Avoiding hundreds of work order mismatches**

Some plants run production in a manufacturing execution system (MES) and have no work orders in their ERP. For them, the plant profile carries this line:

```markdown
- **Production work orders:** MES only
```

Work order identity is then drawn from the MES export, and the run states *"work orders: MES only, per the plant profile"* in place of hundreds of mismatches. The alternative value, ERP, requires that `workorder` is present and also returns the plant's work orders. The skill that acts on this setting is `data-consolidate`, part of the Claude for Manufacturing plugin.